Football fans flood a match-day chat, and most messages are fine. The developer wants the moderation function to return the same three values every time, whether or not Claude found a problem, so the display code needs no special cases. The prompt sent through the Claude API asks for JSON with `violation`, `categories` and an `explanation` that is included only for violations. Anthropic's Python example handles that optional shape by checking the verdict first, with `assessment` as the parsed JSON:

```python
contains_violation = assessment["violation"]

violated_categories = assessment.get("categories", []) if contains_violation else []
explanation = assessment.get("explanation") if contains_violation else None

return contains_violation, violated_categories, explanation
```

`violation` is read directly. The other two fields are fetched with `.get` only when it is true. A clean message yields an empty list and `None`, and a flagged message missing either field falls back to those same defaults.